**Looking for an internal plugin in usage results**

An admin searching usage data for a plugin that their own team built might not find all of its use under its name. In chats reached by the November 20, 2026 session change, the Claude Enterprise Analytics API lacked the names of some plugins not made by Anthropic. The place to look was the Get Plugin Usage endpoint, where such plugins could appear with `third-party` as their `plugin_name`.